Maria runs marketing for a small furniture brand. Every Monday she opens six dashboards, exports spreadsheets, and pastes numbers into one file just to learn how last week went. She wants to ask a question and get an answer that covers every channel.

Adspirer Marketing Analytics & Attribution is a plugin in the Claude marketplace aimed at this job. Its listing calls it "your read-only marketing analytics agent" and promises unified reporting and attribution across every channel a business advertises on, "answered in conversation instead of assembled from dashboards." Attribution here means working out which channel deserves credit for a conversion.

Maria would use the Add to Claude link on the plugin's marketplace page and then put her questions in plain language. Because the plugin is read-only, it analyzes her data without altering any campaign.